**`--workspace-id` on Amazon Bedrock**

`--workspace-id` is a flag of `ant`, the official CLI for the Claude Platform, and `ANTHROPIC_WORKSPACE_ID` is its environment variable. Both keep working when the CLI uses Amazon Bedrock, which you select with `ANTHROPIC_BEDROCK_REGION` or `--bedrock-region`. On Bedrock, `ant` still sends the workspace ID value in the `anthropic-workspace-id` request header.